Claude Opus 5 is the model Anthropic recommended for applications moving off Claude Opus 4.1. The recommendation came in the Aug 5, 2026 changelog entry announcing that Claude Opus 4.1 was retired. According to that entry, any application still calling `claude-opus-4-1-20250805` on the Claude API needs a different model ID, because requests to the old one return an error.